**Adding components to a plugin from the marketplace side**

A marketplace owner can extend a Claude Code plugin that already ships a `plugin.json`. Anything the marketplace entry lists under `commands`, `agents`, `skills`, `outputStyles`, or `themes` is appended to what the manifest declares. Hooks are not appended: if both sides define `PostToolUse` matchers, for instance, the entry's take the place of the manifest's, while events that appear in the manifest alone are untouched. This merging happens when the entry's `strict` field is `true` or left unset.